**Q: Typing the response model for Claude Tag's credential update. Are the timestamps Unix integers? Anything nullable?**

They are strings, not integers. In Anthropic's example response for Update Bundle Credential, a beta endpoint of the Claude API, `created_at` and `updated_at` are UTC timestamp strings ending in `Z`, and `last_used_at` is `null`:

```json
{
  "created_at": "2026-12-09T18:00:00Z",
  "last_used_at": null,
  "updated_at": "2026-12-09T18:00:00Z"
}
```

Parse `created_at` and `updated_at` as date-time strings such as `"2026-12-09T18:00:00Z"`, and let `last_used_at` accept `null` in your model. All three fields belong to the credential object, of type `bundle_credential`, which the endpoint returns with HTTP 200 after a successful update.